At the end of the quarter, an online shop owner receives a flood of receipts and payment notices, and the script that tags them in Gmail begins to run into rate limits partway through.

The Accounting Email Listener, a Python script in the email-agent demo of the anthropics/claude-agent-sdk-demos repository, already paces itself: it waits 0.5 seconds between labeling operations. When rate limits are hit anyway, the fix is to increase that delay, which the shop owner does in the `run_once()` method of `accounting_email_listener.py`. This pause between individual labeling operations is different from the check interval, which is the time between searches for new email and defaults to 5 minutes. She can check her API quotas in the Google Cloud Console and read the Gmail API error messages in the console output.